Users of a spreadsheet-analysis assistant connect and disconnect data sources while they chat: a CRM now, an ad account ten minutes later. The developer currently sends every possible tool from the first turn, to avoid disturbing the prompt cache that the long conversation relies on.

Mid-conversation tool changes fit this case. Released in beta on July 24, 2026, the feature let an application add or remove tools between turns of a conversation while preserving the prompt cache. The CRM tool can appear after the user connects it and go away when they disconnect. Requests include the beta header:

```
anthropic-beta: mid-conversation-tool-changes-2026-07-01
```

The beta covered four models: Claude Fable 5, Claude Mythos 5, Claude Opus 4.8 and Claude Opus 5.